# Worked Example: One Chat Turn in the copilot-kit-ag-ui Quickstart

The copilot-kit-ag-ui quickstart (anthropics/claude-quickstarts) is a finance assistant that links a Claude Managed Agent to CopilotKit's self-hosted runtime over the AG-UI protocol. This example follows its suggested first prompt: "If I invest $500/month at a 7% annual return, what will I have in 20 years?"

1. The Vite + React browser app passes the prompt to the Express server, which sends a `user.message` event to the Managed Agents session. SSE with live previews comes back, and the server relays AG-UI events to the browser.
2. Suppose that the agent, running on `claude-fable-5`, uses bash for the arithmetic. The adapter `@ag-ui/claude-managed-agents` emits `TOOL_CALL_*` events for built-in tool use (web_search, bash, file operations). A wildcard `useRenderTool` registration in `web/src/viz/renderers.tsx` shows the call as `ToolActivity`, a compact expandable activity row.
3. Suppose that it next calls the growth projection tool. This is one of four visual tools given to the adapter as `backendTools`, alongside payoff timeline, budget breakdown and scenario comparison. The adapter streams the call to the browser as `TOOL_CALL_*` events.
4. The tool's handler ignores its input and returns a "rendered to the user" ack, because the rendering itself is the result. The adapter posts the ack back so the turn keeps flowing.
5. Before mounting a component, `renderers.tsx` normalizes the args and parses them through coercing zod schemas. The project's design notes say that CopilotKit's runtime may deliver a typed object, an object with every number stringified, or one whose nested arrays are JSON strings, depending on version, and that blind-spreading `props.parameters` breaks silently when the format shifts.
6. `useRenderTool` mounts the interactive React component inline in the chat. The agent supplied the starting numbers, and the sliders recompute the chart client-side without another agent turn.